A mining and materials analyst knows that his stocks can open lower on a quiet company news day because metal prices or exchange rates shifted overnight. He wants that backdrop in his daily write-up. The morning-note skill, found in the earnings-reviewer plugin of Anthropic's anthropics/financial-services repository, handles it through Market Context, the third category in Step 1, Overnight Developments. That category tells Claude to check four things: overnight futures and pre-market moves, the performance of sector ETFs (exchange-traded funds), relevant commodity or currency moves, and the key economic data releases of the day. His metal prices and exchange rates belong to the third item. Market Context is scanned alongside Earnings & Guidance and News & Events, the two other categories in that step.